**Apart from the steps in each phase, are there standing rules that Claude is given for the whole of `/plugin-dev:create-plugin`?**

There are. This workflow for building Claude Code plugins, part of Anthropic's plugin-dev plugin, gives Claude several instructions that hold throughout all phases. Claude is told to track progress with the TodoWrite tool at every phase and to load skills with the Skill tool when working on specific component types. It is also told to use three specialized agents: agent-creator, plugin-validator and skill-reviewer. Finally, it should ask for user confirmation at key decision points and follow plugin-dev's own patterns as reference examples, alongside the workflow's list of best practices.